A newsletter editor has a long web page stored in a Python variable and is unsure how to lay out the request to Claude. Her draft glues the page and her instruction together in one string, with nothing showing where the page ends.

The Claude Cookbook recipe for summarizing web pages with Claude Haiku (`claude-haiku-5-5`) offers a layout she can copy. It wraps the page content in `<content>` tags, which mark where the page starts and stops, and places the instruction after the closing tag. The whole string then travels as a single user message:

```python
prompt = (
    f"<content>{page_content}</content>Please produce a concise summary of the web page content."
)
messages = [{"role": "user", "content": prompt}]
```

`page_content` is the text of the fetched page. The `messages` list holds one entry with the role `user`, and it is passed to `client.messages.create` in the Anthropic Python library.